Priya, a front-end developer, tries to add her team's code formatter to Claude Code, and the attempt stops with this text:

```text
"github:acme/formatter" was not installed: it is not an http or https link. An npm plugin source must name a registry package (name or name@version) or link to a tarball file. For a plugin in a git repository, use a "github", "url" or "git-subdir" source.
```

She suspects her Wi-Fi, but the cause is the plugin's listing. Claude Code installs plugins from marketplaces, which are catalogs, and this plugin's catalog entry uses an `npm` source. Claude Code checked the entry's `package` value before fetching anything and refused it. The message quotes the refused value, here `github:acme/formatter`, and gives the reason. The sentence `An npm plugin source must name a registry package` can appear when such a plugin fails to install, to update, or to load.